An orchestrator agent in Claude Managed Agents is configured together with the subagents that it is allowed to call, and every one of these agents has its own model. This multiagent orchestration setup implements the orchestrator strategy, in which a frontier Claude model runs the loop and fans subtasks out to lower-cost worker models that carry the bulk of the work.